**Where a Claude Code plugin's language server configs come from**

Language server definitions for a Claude Code plugin load in a fixed sequence: the `.lsp.json` file at the plugin root comes first, and the configs named in the manifest follow in the order they're written. If both define a server called `go`, the manifest's version wins, because the last declaration of a name overrides previous ones. In the manifest, an author can reference a `.json` file, write a name-to-config map inline, or list several of these in an array. The `plugin.json` key that holds them is `lspServers`.